"Update payment method" is the modal in the Claude Console where an organization enters new card details. Reaching it requires logging in with an Admin or Billing role. Go to the Billing page at platform.claude.com/spending/billing, click the pencil icon next to the current payment method, type the new card details into the modal and click "Update."